**Q: For literature reviews, Claude basically just summarizes PubMed papers, doesn't it?**

Anthropic describes more than that, in both the sources and the work. On its Claude for Life Science Teams page, under research synthesis, Anthropic says Claude synthesizes findings across PubMed, bioRxiv and proprietary databases. Beyond pulling findings together, Claude identifies contradictions and generates testable hypotheses with verifiable citations, tailored to a team's research questions, according to Anthropic. The time claim Anthropic makes is that a team can survey hundreds of papers in hours instead of weeks.